`moderate_text(user_text, guidelines)` is the Python function at the center of the Claude Cookbook recipe "Building a moderation filter with Claude" (published March 3, 2024). It fills a prompt template with the guidelines and the user's text, then sends the result as one user message with `max_tokens=1024` and `output_config={"effort": "low"}`.

```python
from anthropic import Anthropic

client = Anthropic()
MODEL_NAME = "claude-haiku-5-5"

def moderate_text(user_text, guidelines):
    prompt_template = """
    You are a content moderation expert tasked with categorizing user-generated text based on the following guidelines:
    {guidelines}
    Here is the user-generated text to categorize:
    <user_text>{user_text}</user_text>
    Based on the guidelines above, classify this text as either ALLOW or BLOCK. Return nothing else.
    """
    prompt = prompt_template.format(user_text=user_text, guidelines=guidelines)
    response = client.messages.create(
        model=MODEL_NAME,
        max_tokens=1024,
        output_config={"effort": "low"},
        messages=[{"role": "user", "content": prompt}],
    )
    return "".join(block.text for block in response.content if block.type == "text").strip()
```